A podcast editing tool in Go has an open session to an MCP server that can trim clips and list episodes. What's missing is the step that puts those operations in Claude's hands.

With the Claude API's Go SDK, each MCP tool is converted by `mcp.NewBetaTool` and the collection goes to the beta tool runner, which handles the tool use loop. The `mcp` package is installed with `go get github.com/anthropics/anthropic-sdk-go/v2/mcp`.

```go
var tools []anthropic.BetaTool
for mcpTool, err := range session.Tools(ctx, nil) {
    if err != nil { log.Fatal(err) }
    tool, err := mcp.NewBetaTool(mcpTool, session)
    if err != nil { log.Fatal(err) }
    tools = append(tools, tool)
}
runner := client.Beta.Messages.NewToolRunner(tools, anthropic.BetaToolRunnerParams{BetaMessageNewParams: params, MaxIterations: 5})
```

`session` is the open MCP session, and `params` is the `anthropic.BetaMessageNewParams` holding the model, `MaxTokens` and messages. No schema or result conversion is written by hand.